**A delayed retry that disconnects a customer**

Consider a back-end job that uses a customer's token to refresh access, fails to record that it did so, and sends the same token again a minute later. That second use falls more than 30 seconds after the first, so the customer's connection ends, and the customer gets no email from Anthropic about it. The cause is refresh token reuse, which back ends must avoid when they use Linked billing, the Claude Platform beta feature for billing usage to a customer's Claude organization.